Two of Kwame's mods work together: one asks for a setting, and the other supplies a substitute. He considered having the second hand back a bare list of values, and he isn't sure what the first would actually receive.

In Claude Code, a mod reads settings by calling `$.settings.read`. If a `settings.read` hook answers with `{ value }`, that call resolves to the hook's `value`. If the caller asked for a particular `key`, it resolves to that key picked out of the `value`. Because the lookup happens on whatever the hook returns, Kwame should return a whole settings object and never an array, for example by spreading the `value` from `next(e)` and setting his key on the copy.

The built-in guard can skip the hook, on a Team or Enterprise login or a managed machine, in a mod he installs or loads with `--plugin-dir`.